Sometimes `--expected-spawn-seconds` passes in a Claude Code self-hosted environment (public beta, Team and Enterprise) with no runner registering and no failure report reaching Anthropic's records. The orchestrator logs narrow it down. A request missing from every replica's log points to restarts or `poll failed` lines. An `ok session=` line shifts attention to whether the runner started and registered soon enough. A `nack failed session=` or `stop: no nack for session=` line confirms the missing report; any hook error precedes it. The next request's `CLAUDE_RUNNER_SPAWN_REASON`, available from v2.1.318 on the orchestrator, is `no_runner_registered`.